**Q: Can I see how my Claude design behaves before I spend material on it? If it works on screen, I figure it's safe.**

You can preview it, but that second assumption is wrong. Claude 3D Builds (beta on Pro, Max, and Ultra plans) has a view called Try it, which new designs include. It places your design in a scene with simulated physics, where you can interact with it and check how it might behave before you make it. The simulation gives an estimate only, and a design that passes can still fail in real use. For anything that could hurt someone if it fails, get a qualified person to review it.